`sk-ant-api01-` at the start of a secret means the key is an Enterprise Admin API key. Its permissions are the scopes that were selected when it was created. The name Compliance Access Key applies to such a key when every scope it holds is a Claude Compliance API scope, for example a key with only `read:compliance_activities` and `read:compliance_user_data`. The prefix gives the key's type, not its list of scopes.